Aoife, a platform engineer at an online retailer, finds that one of her scanned codebases was left behind when her vulnerability tool changed versions. She spends a while searching for a button that would carry it over.

The move of projects to the new Claude Security experience has ended. Most projects in this beta capability for Claude Enterprise plans were moved automatically before the earlier version was retired on November 23, 2026.

To get the code covered again, Aoife can create a new Claude Security project for the same repositories. Two limits apply: a new project doesn't include findings from the earlier version, and its setup and scans are charged at token cost. If she still needs the old findings, the way to get them is to contact her account team or Support by January 12, 2027.